**Q: We lose plenty of bids and I usually just move on. Why would the proposal-builder skill in Anthropic's Small Business plugin bother tracking those?**

The skill's gotchas file says won proposals are tomorrow's comparables (past jobs used to price new ones), lost ones are more valuable still, and nothing else in the plugin captures them. It therefore tells Claude to record each outcome as won, lost or no response, with the final price and the reason when it's known. Its sample record of a loss reads:

```
Ridgeline — lost. USD 18,650. Dana said a competitor came in at USD 16,000.
Our per-unit was USD 3,550; theirs implies about USD 3,050.
```

According to the file, a line like this sharpens every future quote in that category.